`query` and `body`, two request options in the Anthropic TypeScript SDK, overwrite what the method would have sent. Request options are the last argument of a call, as here, where `id` is a batch ID:

```typescript
client.messages.batches.retrieve(id, {}, { query: { baz: "value" } });
```

Setting `query` replaces any query parameters that the method sends, so repeat those inside it. Setting `body` replaces the entire request body. On `client.messages.create()`, that means `model` and `messages` are dropped.